A live chat widget for a hotel shows a "typing" indicator while Claude's answer arrives in pieces. The Java backend uses a one-line callback that sees only the pieces, so the developer guesses with a timer when the answer has ended or broken off.

The Anthropic Java SDK reports both outcomes through `AsyncStreamResponse.Handler`. Pass one to `subscribe()` on an asynchronous stream and override two methods. `onNext` receives each `RawMessageStreamEvent` chunk. `onComplete` receives an `Optional<Throwable>`: a present value means the stream failed, and an empty one means no more chunks are coming.

```java
client.async().messages().createStreaming(params).subscribe(new AsyncStreamResponse.Handler<>() {
    @Override
    public void onNext(RawMessageStreamEvent chunk) {
        IO.println(chunk);
    }

    @Override
    public void onComplete(Optional<Throwable> error) {
        if (error.isPresent()) {
            IO.println("Something went wrong!");
            throw new RuntimeException(error.get());
        } else {
            IO.println("No more chunks!");
        }
    }
});
```

The backend can clear the indicator in `onComplete`. Before JDK 25, swap `IO.println` for `System.out.println`.